Dev runs a small daycare from his home and buys snacks, milk and fruit every week. He would like to put the order together in a conversation with Claude, change quantities as attendance shifts, and then finish the purchase. He wants to know how much of that a grocery plugin covers.

The Shipt plugin's listing in the Claude marketplace names four things that it helps users do through Claude. Users can find available grocery retailers, browse products, build and edit a private cart, and continue checkout in the Shipt shopping experience.

For Dev, those four map onto his week. He can look for an available retailer, browse its products, and add them to a cart. Because the listing says the cart can be edited, he can revise it when two children are out sick. Checkout, by the listing's wording, continues in the Shipt shopping experience.